**Rolling back a plugin that a member owns**

An administrator who finds a broken release in a member's own plugin cannot roll it back through the Plugins API, because changing its served version is refused. Uploading a fixed version is refused too, and so is setting the default for the member's plugin or personal marketplace. The Claude Enterprise API does let the administrator delete that plugin. Each of the refused requests returns status `403`.